**Inspecting or stopping background work in a Claude Desktop session**

To see what a subagent has produced, or to halt a background shell command or dynamic workflow, you need the list of what is running behind the current Code tab session in Claude Desktop. Each entry in that list is clickable, leading to its output in the subagent pane or to a way of stopping it. The list is the **Background tasks** pane, available as soon as the session has such work.